**I'm writing the response parser for invite deletions in Anthropic's beta organization API. What shape should I expect, and is there a stable value I can match on?**

The object is named `InviteDeleteResponse`. Its `type` field gives the deleted object type, and for invites it is always the string `"invite_deleted"`, which is also its default. That makes it a fixed value to match on. The `invite_id` field is a string that holds the ID of the invite.

```
type: "invite_deleted"
invite_id: string
```

The object also carries a string field named `id`, but it is deprecated and always equals `invite_id`, so read `invite_id` in your parser.